**Q: We're on a Claude Team plan and I'd like to manage Claude's Slack settings from code. Can I just start calling the Claude Tag API?**

No. The Claude Tag API, which holds Claude Tag's settings for Slack channels and workspaces, is available to Claude Enterprise organizations only. Any organization that isn't a Claude Enterprise organization can't use it.

If your company does have Claude Enterprise, note that the API is still in beta. Its beta header value is `experimental-claude-tag-2026-10-21`. In the Python SDK, the calls sit under the beta namespace, for example `client.beta.organization.claude_tag.slack_channels`.